**I thought plugins were a terminal thing. Can I extend Claude Code from the desktop app too?**

You can. Plugins can be installed in Claude Code Desktop, the Code tab of the Claude desktop app, to give it more capabilities. A plugin can add skills, agents, MCP servers, and more. Skills, for instance, are reusable prompts you invoke whenever you need them, such as a code review checklist.

Skills that come from plugins are browsable in the same place as other commands: type `/` or click **+** → **Slash commands**, and plugin skills appear along with built-in commands and custom skills. The desktop app includes Claude Code, so the Code tab doesn't require installing the CLI or Node.js.